`zoomSdk.config()` is the first Zoom Apps SDK call in the Zoom plugin's example for starting Collaborate mode, the feature that shares app state across meeting participants. After importing `zoomSdk` from `@zoom/appssdk`, the example passes `version: '0.16'` and seven capabilities: `startCollaborate`, `onCollaborateChange`, `connect`, `postMessage`, `onConnect`, `onMessage` and `getMeetingUUID`.

```javascript
import zoomSdk from '@zoom/appssdk';

await zoomSdk.config({
  capabilities: [
    'startCollaborate', 'onCollaborateChange',
    'connect', 'postMessage', 'onConnect', 'onMessage',
    'getMeetingUUID'
  ],
  version: '0.16'
});
```